**The socket dropped mid-refresh, after my request had already gone out. What now, step by step?**

For Claude Platform OAuth Linked billing (beta), a network drop after sending, or a `5xx` other than a `503` refusal (`retry-after` plus top-level `"type": "error"`), means the refresh might have worked.

1. Send the same refresh token once more, immediately. `auth.claude.com` must receive it within 30 seconds of replacing the token. You can't see that moment, so count from your first send and leave travel time.
2. If new tokens come back, store them and use only them.
3. If you get anything else, no answer, or can't send in time, don't send that token again. An unrecoverable lost answer means you stop refreshing that customer and link them again.